**The `if not calls:` branch of a Claude async tool loop**

`if not calls:` handles a Messages API response that has no `tool_use` block. In Anthropic's Python example, which uses `claude-opus-5-6`, the model may finish its turn while a background call is unfinished, so this branch does not simply exit. It stores the response with `add_response`, then `take_finished` waits up to `MAX_IDLE_SECONDS = 1800` (30 minutes) and collects finished calls. Any late results are stored by `add_results` for the next request. The function returns if none arrive or nothing was running.

```python
if not calls:
    add_response(response.content)
    late_results = take_finished(MAX_IDLE_SECONDS)
    if not late_results:
        return
    add_results(late_results)
    continue
```